Invalid thinking and duplicated context after a compaction, with no error in the response, can come from messages that were summarized but never removed. A request that contains both a summary and the original messages behind it can succeed, yet the content reaches the model two times. On models with preserved thinking, the leftover messages also invalidate their own thinking and the thinking of later turns. The fix is to keep nothing from the summarized range once the request adopts the `compaction` block, the signed summary returned by on-demand compaction in the Claude API (beta `compact-2026-09-04`).